A notebook kernel that already imported an older Claude Agent SDK keeps using it after an upgrade until the kernel is restarted. To catch an outdated SDK before launching a dynamic workflow (a Claude Code orchestration script that spawns subagents), have Python stop on anything below `(0, 2, 90)`. The check pulls three numbers out of `claude_agent_sdk.__version__` with a regular expression:

```python
import re
import claude_agent_sdk

m = re.match(r"(\d+)\.(\d+)\.(\d+)", claude_agent_sdk.__version__)
installed = tuple(int(g) for g in m.groups()) if m else (0, 0, 0)
assert installed >= (0, 2, 90), "SDK too old: reinstall, then restart the kernel"
```

The remedy for a too-old version has two steps in order: reinstall `claude-agent-sdk`, then restart the kernel.